**My primary model supports fast mode. Does the Opus 4.8 change still touch me?**

*We send `speed: "fast"` to Claude Opus 5.5, and Claude Opus 4.8 is only our backup. I assumed I could ignore the announcement.*

Don't ignore it yet. Fast mode was removed for Claude Opus 4.8 on November 30, 2026, and requests to `claude-opus-4-8` with `speed: "fast"` return an error. If your fast mode requests can fall back to that model, look at its fallback entry and check the `speed` setting. This matters for both ways of falling back: server-side fallback and the SDK middleware. Anthropic's "Fallback with fast mode" guidance says what to set for `speed` in each case.